The `k12-lesson-differentiation` skill in Anthropic's k12-teacher-skills repository tells Claude to pick each document's format by what the document needs, not by what it is called. A document becomes a Claude Doc when exact format and style don't matter to its reader. It becomes Design pages, laid out on a Design canvas, as soon as element placement, spacing, font size or blank space matter, or when it must print exactly as laid out. When uncertain, Claude is to go with Design pages.